**DirectoryAdded runs in the background**

A `DirectoryAdded` hook in Claude Code runs after a directory is added mid-session with `/add-dir` or the SDK `register_repo_root` control request, and Claude Code doesn't wait for it. The add completes immediately while the hook works in the background under the 600-second default timeout. These hooks have no decision control: the add is already finished when they run, so they can't block it. Claude Code discards the `continue` field from their JSON output.